# Troubleshooting: a Claude Approvals rule matches the wrong files

A rule in `.claude/approvals.yml` selects changed files through the patterns under its `paths` key. When the selection surprises you, look for your symptom here.

**A folder name matches nothing.** A bare `infra` matches no file inside the folder, and Claude Approvals refuses `infra/`. Write `infra/**` to get every file in it.

**Markdown files in subfolders are missed.** `*` covers any characters within one folder, so `*.md` finds only the Markdown files beside the policy file's `.claude` folder. `**/*.md` reaches any depth.

**`**` is attached to other characters.** It has to be a whole segment, as in `**/*.go`. It spans any number of folders, dot folders included.

**The pattern starts from the wrong place.** Write each one as a path from the directory that holds the `.claude` folder.

**A file moved out of a folder still triggers that folder's rule.** This is expected, because a moved file counts at its old path and at its new one.

**An excluded file still needs approval.** A pattern such as `"!docs/**"` takes files out of its own rule only, and other rules can still match them.

**The rule holds only exclusions.** At least one pattern has to have no `!`:

```yaml
paths: ["**", "!docs/**"]
```

**You're listing near-identical patterns.** Three forms can shorten them: `{a,b}` gives alternatives, `[ab]` matches one character of a set, and `?` matches any one character.